**Using AWS credentials to remove a finished batch**

With an AWS access key ID, secret access key and session token, plus a workspace ID, you can remove a Message Batch that is done processing. The `--aws-sigv4` option makes curl sign the request, `--user` supplies the key pair, and the workspace goes in a header:

```bash
curl https://aws-external-anthropic.$AWS_REGION.api.aws/v1/messages/batches/$MESSAGE_BATCH_ID \
    -X DELETE \
    -H 'anthropic-version: 2026-10-21' \
    --aws-sigv4 "aws:amz:$AWS_REGION:aws-external-anthropic" \
    --user "$AWS_ACCESS_KEY_ID:$AWS_SECRET_ACCESS_KEY" \
    -H "x-amz-security-token: $AWS_SESSION_TOKEN" \
    -H "anthropic-workspace-id: $ANTHROPIC_AWS_WORKSPACE_ID"
```

A running batch must be canceled before deletion. This is the Claude Platform on AWS form of the beta reference's Delete a Message Batch endpoint.